Some 468,000 hours of equivalent expert effort is how a Claude customer case study values one year of automated security work. The figure corresponds to over 5 million tool calls made across 12 months, where a single call averaged roughly 5 minutes of an analyst's work. Those calls were made by Atlas, the platform on which the managed detection and response provider eSentire uses Claude to investigate threats autonomously.